**`forceLoginOrgUUID` for a move to standard Claude Desktop**

`forceLoginOrgUUID` is the key an administrator sets when moving devices from the Enterprise Admin Console to standard Claude Desktop. Deploy a profile of standard Claude Desktop keys, and give `forceLoginOrgUUID` the ID of the organization that your users move to. The key needs to stay in the profile: on Claude Desktop 2.37337.0 or later, a device without it goes back to the admin console's configuration at its next launch, and the user isn't asked.